**Tracking learning across an organization through Claude**

To see how learning is landing across an organization, an administrator can run live reports on three things: progress, engagement, and adoption. The same administrator can manage groups, their members, and assignments through an AI assistant. All of this depends on one condition, which is authenticating first. These capabilities make up the team admin side of the DataCamp plugin, as described in its Claude marketplace listing.